Madhav Chavan, co-founder of Pratham International, described what he sees in AI for education in Anthropic's customer story on the nonprofit. His words were: "AI tools like Claude give us a way to reimagine learning for students who do not have access to advanced educational resources." Pratham uses Claude in its Anytime Testing Machine (ATM), a practice assessment system that grades student answers and delivers personalized feedback.